A response validator that rejects anything unfamiliar assumes more than the Claude API commits to. Outputs may gain additional values, enum-like outputs (those chosen from a list of named options) may gain new variants, specific error types may be raised under different conditions, and requests may accept additional optional inputs. All four can happen inside a single version. What the validator can rely on is Anthropic's per-version guarantee: for a given `anthropic-version`, input and output parameters that already exist are kept.